**`managed-agents/chat-sdk`**

`managed-agents/chat-sdk` is a directory in the `anthropics/claude-quickstarts` GitHub repository that holds a research analyst application. It runs as a browser chat built with Vercel's Chat SDK and is backed by Claude Managed Agents (beta). Every conversation corresponds to one persistent session, which is a running instance of the agent. The session streams its reply into the chat, and a live feed displays the tool calls as the agent makes them.